**`base64.standard_b64encode` for Claude image data (Python)**

`base64.standard_b64encode` encodes the bytes of an image file so they can be sent in a Claude API message. In Python, the file is opened in binary mode with `"rb"`, its contents are encoded, and `.decode("utf-8")` turns the result into a string. That string becomes the `data` value in the `source` of a base64 image block.

```python
import base64

with open("image.png", "rb") as f:
    image_bytes = base64.standard_b64encode(f.read()).decode("utf-8")
```